An internal admin console at a logistics firm needs a screen where staff browse, edit and clean up the company's saved AI assistant setups. The developer has sketched a "Delete" button and wants to know which HTTP call sits behind each control.

Claude Managed Agents (beta, header `anthropic-beta: managed-agents-2026-04-01`) calls these saved configurations agents and offers six endpoints:

```
GET  /v1/agents                      ListAgents
POST /v1/agents                      CreateAgent
GET  /v1/agents/{agent_id}           GetAgent
POST /v1/agents/{agent_id}           UpdateAgent
POST /v1/agents/{agent_id}/archive   ArchiveAgent
GET  /v1/agents/{agent_id}/versions  ListAgentVersions
```

Agents have no delete endpoint, so the button has to become "Archive", which permanently makes the agent read-only. The edit form submits a `POST` to the agent's own path, and a history tab can draw on ListAgentVersions.